Placing a resource's contents directly into a prompt or a tool call result takes a content block whose `type` is `"resource"` in the 2026-07-28 schema of the Model Context Protocol (MCP). The contents go in the mandatory `resource` field as `TextResourceContents` or `BlobResourceContents`, and the block may also have `annotations` and `_meta`. MCP calls this block `EmbeddedResource`. The client decides the best way to render it for the LLM, the user, or both.

```json
{
  "type": "resource",
  "resource": {
    "uri": "file:///example.txt",
    "mimeType": "text/plain",
    "text": "Resource content"
  }
}
```